**Q: Is there a proxy option that suppresses 421s and redirects? Our Claude Enterprise MCP tunnel keeps logging them under `request completed`.**

The proxy isn't where this gets fixed. In an MCP tunnel, the proxy is the component that forwards requests to your MCP server, and it returns the server's response unchanged. The status on a `request completed` line is your server's own answer, so the correction depends on the code:

- **421:** change the server's settings, because it refused the `Host` header.
- **301, 302, 307, or 308:** change the connector URL so that it holds the final path.

For a research preview tunnel in claude.ai, this guidance applies only on release 3.0.0 or later.